**Q: We skipped a bunch of releases and are jumping from Claude Opus 4.1 straight to Claude Opus 5.6. Are there quiet differences specific to starting that far back?**

Yes, two that can affect you even when every request succeeds.

Thinking from earlier turns is the first. Claude Opus 4.1 strips those thinking blocks, while Claude Opus 5.6 keeps them in context and counts them as input tokens. Include them when you estimate the input size of a multi-turn conversation.

String tool parameters are the second. On Claude Opus 5.6 they keep their leading and trailing newlines. A tool that compares a string argument for an exact match can therefore receive newlines it didn't see on Claude Opus 4.1, so check every tool that matches strings exactly.